An engineer at Priya's accounting firm built a plugin around the firm's month-end closing routine and keeps it in GitLab. A contractor delivered a second one as a compressed archive. So far Priya has been forwarding both by email and hoping that the bookkeepers set them up.

As the Owner of the firm's Claude Team organization, she can add them centrally. Owners on Claude Team and Enterprise plans can add their organization's own plugins for claude.ai and Cowork from a GitHub repository, a GitLab repository or a zip file. Priya goes to **Organization settings > Plugins & skills** and opens the **Inventory** tab, or the **Plugins** page in the layout with a **Library** group, where the **Add** menu or **Add plugins** button appears. The engineer's plugin comes from its GitLab repository and the contractor's from the zip file. She then sets each plugin's availability.